**Turning Claude Code telemetry off for all developers**

Operational telemetry from Claude Code falls outside customer-managed encryption keys (CMEK) on any session that goes through an LLM gateway or uses a custom `ANTHROPIC_BASE_URL`. An organization that uses CMEK and routes sessions this way may therefore want telemetry switched off across its whole developer base. The way to reach every developer is managed settings, and the setting to deliver through them is `DISABLE_TELEMETRY`.